**Comparison: what Notion had in place and what it planned**

In a Q&A with Anthropic, Notion product manager Eric Liu discussed External Agents, the Notion feature built on Claude Managed Agents that lets customers create Claude agents. Some of his statements described how the product already worked. Others answered a question about how Notion would change over the next six months.

| Topic | Status at the interview | Liu's account |
|---|---|---|
| Agent visibility | In place | Each new agent starts private and must be shared explicitly. |
| Starter skills | In place | Claude's publicly available skills for making PowerPoints, PDFs and docs are preloaded. |
| User feedback | In place | Remarks such as "this is a great prototype" or "this is a great PDF" feed into the skills. |
| Interface | Changing | It is becoming more about human beings reviewing the work of agents. |
| Page and database | Staying | Notion would keep the same primitives around them. |
| Version control, humans in the loop | Planned | Notion was going to build a lot more around both. |

A skill, in Liu's usage, captures how an agent should do a piece of work. The feedback row carries a further claim from him: quality keeps improving without a person manually updating the knowledge base.

The last three rows come from his six-month outlook, so the planned items are stated intentions and not shipped features. In that same answer, Liu called Notion "the translation layer to agents."